Knowing how a system fails is what makes its next level of autonomy safe, and that knowledge is gained at the intermediate stages between supervision and independence. On this reasoning, going straight from "this works interactively" to "let it run autonomously" is a temptation to resist. The argument belongs to Twilio's Michael Carpenter, who made it when describing the Feature Factory, the development system he built with Claude Code.